# Tasks and incognito chats compared in Claude Desktop on 3P

Under Unified Claude, the single Claude tab of Claude Desktop on third-party platforms (3P), each message from the home screen starts a task, a conversation in which Claude has more tools than in a chat. An incognito chat is a different kind of conversation that stays out of history and search. It is available in 20.10192.0 or later when `incognitoChatsEnabled` is `true`. The two are restricted in different ways.

**Tasks are limited by the administrator.** Settings such as `disabledBuiltinTools`, `builtinToolPolicy`, `allowedWorkspaceFolders`, and `scheduledTasksEnabled` narrow what Claude can do in a task.

**Incognito chats come with limits of their own.**

| Capability | In an incognito chat |
|---|---|
| Read files the user attaches | Yes |
| Create or change files | No |
| Create or change artifacts | No |
| Run code | No |
| Load plugins the user uploaded | No |
| Load plugins from a marketplace that isn't the organization's | No |
| Load the organization's plugins | Yes |
| Load plugins from the organization's marketplaces | Yes |

The plugins that do load behave normally in one important respect: their hooks receive prompts and tool results, exactly as in any other chat.

A user who wants to ask about an attached document can do so in an incognito chat. A user who needs Claude to edit files in a folder needs a task, within whatever the administrator's settings allow.